Checking only the executor's data retention rules is not enough before sending a request with the beta advisor tool. The executor is the model that performs the task, and the advisor model that it consults can bring a rule of its own: 30-day data retention, waived only for organizations that qualify for zero data retention with such models. When the organization or workspace falls short of the rule, the request fails. Models that carry it are called Covered Models, and Claude Opus 5.6 is one.